**"No previews must mean no change"**

"No previews must mean no change" is a rule in the Chat SDK × Claude Managed Agents quickstart (anthropics/claude-quickstarts) about running without token streaming. It covers two cases: an organization without session streaming, and an `@anthropic-ai/sdk` version without `event_deltas`, the query param that delivers preview fragments. In either case the same event loop sees only buffered events and posts each one whole. The pre-streaming behavior is preserved as the degraded path rather than as a second code path.